When a portfolio manager wants to see cross-asset moves around an event, or a roll-up of metrics from portfolio companies, the manager can ask Claude for an interactive dashboard based on the data that the firm has connected. Anthropic lists this under "Creating dashboards on demand" in the portfolio management and deals chapter of its guide "The AI Investment Firm."